A sales operations analyst at a furniture wholesaler had been building charts with Claude Dashboards. One morning a coworker mentioned a product called Claude Data, and she wondered whether this was a separate tool she needed to request or learn.

It is the same product under a new name. Anthropic's Claude changelog announced that Claude Dashboards had become generally available and that it would be called Claude Data. The reason Anthropic gave for the name is that the product covers more than dashboards: Claude can also help draft data stories or narrated videos from a user's metrics. When the analyst sees "Claude Data" mentioned by colleagues or in the changelog, it refers to the generally available version of Claude Dashboards.